Clicking through from a proposal report to the TRES Finance ledger, a reconciliation specialist wonders why every count in the report carries a tilde. In the HTML report produced by the `tres-rollup-rules` skill of the TRES Finance plugin for Claude Code, the volume column is always titled `Volume (sub-tx / tx)`. It shows two numbers validated by the review gate: the sub-transaction count and the distinct parent-transaction count, always prefixed with `~`, as in `~1,240 / ~310`. The tilde concerns the per-candidate "Preview matched txs" link, which opens the ledger: the ledger's filters cannot express every rollup rule filter exactly, so the `~` sets that expectation for anyone comparing the two views.